**Local Falcon in the Claude Marketplace**

Local Falcon is a plugin for Claude, listed in the Claude marketplace at claude.com/marketplace/plugins/local-falcon. Its one-line description there calls it an "AI visibility and local search intelligence platform".

The listing makes two main claims about what the plugin adds. The first concerns data: Local Falcon, it says, gives Claude access to real-time local search data across Google Maps, Apple Maps, and AI search platforms. The coverage therefore takes in two named map services and a third category, AI search platforms, whose members the listing does not name.

The second claim concerns tools, meaning the named operations that the plugin makes available to Claude. The listing puts their number at 37 and says that they span five areas:

1. Geo-grid rank tracking
2. Competitor intelligence
3. Campaign management
4. Google Business Profile monitoring
5. AI search visibility tracking

With these tools, in the listing's own words, "Claude becomes a full-service local search and AI visibility analyst." That sentence is the listing's characterization of the plugin.

The scan tools are the first to appear in the listing's tool list, and they give a small example of how the tools are named. `runLocalFalconScan` carries the verb "run" and refers to a scan. `listLocalFalconScanReports` carries the verb "list" and refers to scan reports in the plural. `getLocalFalconReport` carries the verb "get" and refers to a report in the singular. The word "Scan" appears in the first two names but is absent from `getLocalFalconReport`.